Running the whole procedure at someone who asked one question or brought one idea is a failure mode in Claude API latency optimization, and so is steering that person off their topic. A single question gets an answer. A single idea gets tried first. When the time is being spent somewhere the idea can't reach, the way to show it is with a number. Trying the idea does not lower the bar for success: it is called a win only after the project's eval shows quality held and a measurement shows the wait fell.